Serious enterprise AI vendors commonly deliver their terms as a package of master agreement, DPA (the data protection document) and AI addendum. Other vendors' terms come as an acceptable use policy, as universal terms of service in which the AI provisions are often buried, or as a standalone AI agreement or addendum, the most structured option. This four-way description of possible inputs comes from vendor-ai-review, a skill in the ai-governance-legal plugin of Anthropic's claude-for-legal repository.